A tax adviser has a client holding one token bought at widely different prices. The client wants sales matched against the most expensive purchases so that the books show the largest possible loss.

TRES Finance has a cost basis strategy for that. As the tres-cost-basis skill in the TRES Finance plugin for Claude Code explains it, MAX_LOSSES sells the highest-cost lots first, maximizing realized losses, which is tax-loss harvesting. A lot is a quantity of the asset acquired at a given cost.

Its mirror image is MAX_GAINS, which sells the lowest-cost lots first and so maximizes realized gains. Both select lots by cost, whereas FIFO and LIFO select them by when they were acquired. The adviser's request corresponds to the enum value `MAX_LOSSES`, and the skill has Claude confirm with the user before changing the strategy.